**Q: I tried adding my new credit card in Claude's Personal Finance and got "Nothing new was linked." What did I do wrong?**

That message, like "[Bank] is already linked.", means Claude found no new account. To add the card, link the bank again. When you reach Plaid, the network Claude uses to connect to banks, share the new card and every other account you want Claude to read, including the ones you shared before. If Claude says the bank is already linked and offers "Switch to the new link," that option replaces the old sign-in, and Claude then reads only the accounts you shared this time. Personal Finance is in beta on Pro, Max, and Ultra plans in the US only.